**Where a memstore_ ID comes from**

An ID that starts with `memstore_`, such as `memstore_01NKkumXZXY8mEhoRA3xhBvN`, identifies a Claude Managed Agents memory store, the beta container that holds an agent's text-file notes between sessions. You get one by creating a store. In Python, pass a name and a description of the store's purpose to `client.beta.memory_stores.create` and read `id` from the returned object:

```python
from anthropic import Anthropic

client = Anthropic()
store = client.beta.memory_stores.create(
    name="Shopper Preferences",
    description="Sizes, style, budget and materials to avoid for one customer.",
)
store_id = store.id
```